**Q: Our students will ask Claude several hundred questions about the same long play. How do I avoid treating the play as new material in each batched request? Python.**

Combine prompt caching with the Message Batches API, which runs Messages API requests asynchronously at 50% of standard prices. Put the play in a system text block carrying `cache_control`, define the system list once, and give that list to every request:

```python
shared_system = [
    {"type": "text", "text": "You are a literary analyst."},
    {"type": "text", "text": large_document_text,
     "cache_control": {"type": "ephemeral"}},
]

params = MessageCreateParamsNonStreaming(
    model="claude-opus-5-6",
    max_tokens=16000,
    system=shared_system,
    messages=[{"role": "user", "content": question}],
)
```

The first block is a short role instruction, and the second holds the document plus the cache marker. Build one such `params` object per question, always with `system=shared_system`, and wrap each in a `Request`.